**Why a plant needs an intake step for RFQs**

A request for quotation (RFQ) is, in the words of the customer-inquiry-intake skill, a customer asking "what would this cost, and when could I have it?" The skill belongs to Claude for Manufacturing, a plugin in Anthropic's GitHub repository anthropics/claude-plugins-official. The plugin's skills cover plant work such as quoting make-to-order jobs, writing nonconformances and 8Ds, diagnosing breakdowns and reporting the morning numbers. According to its README, the plugin is a reference implementation: it is not actively maintained or monitored, it does not accept contributions, and it is provided AS IS, without warranty.

The skill starts from the observation that make-to-order manufacturing has no standard RFQ format. Whatever arrives, the estimator begins the same way, by putting specs, quantities, dates and terms into a consistent shape and working out what is missing. The skill calls that extraction mechanical and high-volume, and says it is currently done by the most expensive person in the department.

Because the format varies, the skill accepts the request in whatever shape it came. A PDF drawing package qualifies, and so do a 40-line spreadsheet, a portal export, a phone photo of a marked-up print and a forwarded email thread where the real requirement sits four messages down. From any of these, Claude pulls specifications, quantities and dates into one consistent intake form, and each field on that form can be traced to the file and page it came from.

Ordinary estimator talk is the cue for using it. The skill's description lists "an RFQ came in," "can we quote this," "should we bid this job," "read this inquiry," and "what's missing from this RFQ?" as the kinds of request it is meant to handle.